**Claude Sonnet 4.5 in Qualified Health's platform**

Claude Sonnet 4.5 is the model that Qualified Health used to build its AI platform, according to Anthropic's case study on Qualified Health and the University of Texas System. The platform helps health systems identify patients who qualify for proven, evidence-based interventions. It does this at population scale, working across a health system's patient population.